Three causes of chat message deletion are handled in the Zoom plugin's Windows example for the Zoom Meeting SDK. Removal by the sender is `SDKChatMessageDeleteType_By_Self`, removal by the host is `SDKChatMessageDeleteType_By_Host`, and removal by DLP policy is `SDKChatMessageDeleteType_By_DLP`. The cause arrives in `deleteBy`, together with the message ID in `msgID`, when the SDK calls `onChatMsgDeleteNotification`:

```cpp
// Called when a message is deleted
virtual void onChatMsgDeleteNotification(
    const zchar_t* msgID,
    ZOOMSDK::SDKChatMessageDeleteType deleteBy
) override;
```